Most calls in a PHP wedding-planning tool are short, such as rewording a line on an invitation, and the developer wants them cut off after 20 seconds. One call, which drafts a full day-of schedule, needs more room. Building a second client object only for that call feels clumsy.

A single client is enough in the Anthropic PHP SDK. Settings such as `maxRetries`, `timeout` and `streamIdleTimeout` are request options, created with `Anthropic\RequestOptions::with(...)` and handed over through the named argument `requestOptions:`. Given to `new Client(...)`, they become the default for every request. Given to a method call, they configure that request alone:

```php
use Anthropic\Messages\Model;
use Anthropic\RequestOptions;

$client = new Client(requestOptions: RequestOptions::with(timeout: 20));

$schedule = $client->messages->create(
    maxTokens: 1024,
    messages: [['role' => 'user', 'content' => 'Draft a wedding day schedule']],
    model: Model::CLAUDE_OPUS_5_6,
    requestOptions: RequestOptions::with(timeout: 60),
);
```

The `timeout` values are in seconds.